**Volumes deleted right after enabling retention, or kept past it**

Two timing effects surprise operators of self-hosted Claude Managed Agents on Kubernetes who enable age-based volume cleanup. Long-stopped sandboxes can start losing their `/workspace` volumes about 5 minutes after the change, because earlier stopped days are included. A volume can also outlast the configured period, which makes archiving the session the right step when files have to be removed. To protect sessions that may resume, add the longest wait for a message to the longest outage and set `dispatcher.retentionDays` in `cma-values.yaml` above that total.